**Glossary: the running parts of openshell-policy on OpenShell 0.1.2**

These entries describe the openshell-policy reference in anthropics/claude-quickstarts, which hosts Claude Managed Agents tools in NVIDIA OpenShell sandboxes, as observed with the docker driver on Docker Desktop on Apple silicon.

**Workload container.** One of the two containers in a sandbox. It runs as a non-root user, holds no capabilities and has `network_mode=none`.

**Supervisor container.** The other container. It runs as `nobody` with a read-only root and host networking, and reaches the gateway over the Docker host's loopback. When gateway TLS is enabled, the docker driver needs `guest_tls_ca`, `guest_tls_cert` and `guest_tls_key` for the client certificate that each supervisor presents.

**Gateway.** The reference runs it in a container (`stack/openshell/`), along with an ops container (`scripts/ops`), because on Docker Desktop the loopback in question belongs to the Linux VM and the Mac cannot reach it. Its own settings are a known limit: a gateway-wide policy, or `proposal_approval_mode=auto`, would let changes bypass the reviewer. `stack/openshell-settings.sh` configures them, and nothing in the reference verifies them afterwards.

**Sandbox image.** Its name is `localhost/shs-openshell-policy:latest`. Passing the short form `--from shs-openshell-policy` sends OpenShell to its community registry, where the lookup fails.

**`base.yaml`.** The only origin of filesystem, Landlock and process rules. OpenShell locks those rules in when a sandbox starts, and the design never expands them.

**Session event stream.** The Managed Agents record of a session, and the place to find tool calls. Each appears as an `agent.tool_use` event carrying `evaluated_permission`; openshell-policy does not record them.